A cleanup script at a wedding planning agency hard-deletes old Claude chats through the Compliance API. Its author plans to add the export step next sprint, reasoning that anything removed by mistake can be fetched back.

That order loses data, because the Compliance API cannot restore deleted content. Four cases are unrecoverable: content hard-deleted through the Compliance API itself, chat content that a user deleted in claude.ai, deleted remote sessions (sessions that ran in the cloud), and content removed by the organization's retention policy.

The export therefore comes first. The script should read the chats and files that the agency wants to keep, using the chat, message, and file endpoints with a Compliance Access Key carrying `read:compliance_user_data`, and store them before it deletes anything. Users can delete chats too, so the export should not wait for cleanup day.